Half-finished invoice summaries keep landing in a bookkeeper's inbox. The Go worker behind them mails out whatever text it has collected as soon as its Claude Managed Agents session reports being idle.

Idle has more than one meaning. A `BetaManagedAgentsSessionStatusIdleEvent` whose `StopReason.Type` is `"requires_action"` says that the session is waiting on the client, for example for a decision about a paused tool call. The turn is not over, and the worker has to remain on the stream. Any other stop reason type lets it leave.

In the Anthropic Go SDK, where sessions sit under `client.Beta`, the check belongs in the type switch of a loop labelled `events:`.

```go
case anthropic.BetaManagedAgentsSessionStatusIdleEvent:
    if event.StopReason.Type != "requires_action" {
        break events
    }
```

Staying connected is not enough by itself. Each paused call is answered at its own event, with a tool confirmation sent through `client.Beta.Sessions.Events.Send`.